**Decision guide: which analysis or financing skill fits a QuickBooks question**

The "[Retiring] Intuit QuickBooks" plugin in the Claude marketplace, which stops working in January 2027, includes several skills for understanding a business. Each skill is a named capability with a description of its purpose. The kind of question decides which one applies.

**Is the question broad?** Questions like "how's my business doing?" or "give me the big picture" belong to `business-health-check`. It draws on multiple Intuit QuickBooks app reports and synthesizes them into a QuickBooks business health briefing.

**Is it about what staff cost?** Choose `analyze-payroll-cost`. Working from connected data such as payroll run, employee, payslip and paycheck data, it examines QuickBooks Payroll cost, changes in payroll spend, top-paid employees and pay item drivers, and it covers practical ideas for controlling payroll cost.

**Is it about how the company compares with others?** The skill for this is `industry-benchmark`, which measures the user's connected QuickBooks company against industry peers using the company's QuickBooks financial data. It carries a condition: it is to be used only when the numbers come from the user's connected QuickBooks account.

**Is it about borrowing?** The `lending` skill covers QuickBooks Capital small-business financing. Its scope includes the QuickBooks Term Loan, the Line of Credit, the Intuit Business Credit Card (issued by WebBank) and the QuickBooks Business Loan Marketplace.